Refusal fallback billing on the Claude API covers two pieces of work. Server-side refusal fallbacks, a beta feature enabled with the `fallbacks` parameter, re-run a policy-declined request on a second model in the same call. If the first model, such as `claude-fable-5-2`, declines mid-stream, that attempt is billed at normal rates. The rescue is billed at the fallback model's own rates, and cache repricing is applied automatically. These terms describe a mid-stream decline; a decline that comes before any output falls under Anthropic's separate rules on how refusals are billed.